Expecting that outside clients might someday get access, a developer at a landscaping contractor plans to label every Claude organization as customer-facing, including the one behind a crew-scheduling assistant. She assumes labels can be edited afterward.

On Claude Platform, that plan has two problems. During setup of Enterprise Frontier Safeguards (EFS), which is in beta, the Verification Portal, Anthropic's site for applying to programs, asks how each organization is used. The answer, **Internal use** or **Customer use**, has to match real use as the EFS setup guide defines those terms. Selecting **Customer use** is also a choice that the company can't undo itself. She should read the setup guide's definitions, compare each organization's actual use against them, and have every answer decided before she opens the setup prompts.